**A conversation before launch: network exposure and data retention for self-hosted Managed Agents**

Priya, who runs the company network, sat down with Marco, who was deploying self-hosted sandbox workers for Claude Managed Agents. These workers are processes on the company's hosts that pick up session work from a queue.

**Priya:** Which inbound port do you need from me?

**Marco:** None, if we go always-on. That kind of worker is a long-running process that keeps polling the queue, and every request it makes is outbound HTTPS. We expose no endpoint to Anthropic.

**Priya:** So something sits there polling all night, even with no sessions.

**Marco:** Yes. The alternative is webhook-triggered. A handler wakes when the `session.status_run_started` event arrives and only then begins to poll. We lose the idle poller, but you would have to give me a webhook endpoint that Anthropic can reach.

**Priya:** Outbound only is less work for my team, so start there. How mature is the feature?

**Marco:** It's in beta, with the beta header `managed-agents-2026-04-01`. The status is the same on the Claude API and on Claude Platform on AWS, so choosing between them doesn't get us out of beta.

**Priya:** For my inventory, does running the tools on our hosts mean that nothing is retained?

**Marco:** No. Managed Agents is not eligible for zero data retention, or ZDR. The one exception is self-hosted Managed Agents under Legacy ZDR. A session is a stateful resource, and its transcript persists until we delete it.

**Priya:** I'll record it as always-on, outbound HTTPS only, beta, with transcripts kept until deleted.